The brand-voice-audit skill belongs to the Brand Tone Skills - Automations.app plugin, listed in the Claude marketplace on claude.com. As the listing describes it, the skill audits approved brand writing samples and identifies recurring voice traits, language patterns and inconsistencies in them. It separates observed evidence from guesses. Voice discovery is one of the uses given for it.